**Customer-managed encryption keys (CMEK) with Claude Science**

Customer-managed encryption keys (CMEK) are compatible with Claude Science: an organization that uses them can turn it on. The content Anthropic stores from the Claude Science desktop app is then encrypted under the organization's key. That includes the model-call logs of members' conversations with Claude, the skills members publish, and, for Enterprise organizations with the Compliance API enabled, session transcripts. The standalone app closed on December 16, 2026 (January 8, 2027 for Enterprise).